The Maven Bio connector, listed in the Claude marketplace, resolves messy names, aliases and internal codes to canonical entities, meaning that different labels for one thing lead to a single standard record. Its listing gives a concrete case: "AZD6738" and "ceralasertib" land on the same drug. Name resolution is the first of the capabilities that the listing attributes to the connector.